**When an app's own message types alter the transcript**

Storing a Claude API transcript in an application's internal message classes is a route to unintended changes if the conversion does not carry everything back. What gets resent to Claude Mythos 5.1 then differs from the original, even though no code set out to rewrite a turn. A reminder added for a single turn and removed on the next produces a similar mismatch. Preserved thinking, which requires replayed `thinking` blocks to match their original conversation, counts such indirect changes as edits like any other.